A podcast-production assistant on Claude Opus 5.6 (`claude-opus-5-6`) shows a timeline while it works through tools. The developer has turned on summaries with `"thinking": {"type": "adaptive", "display": "summarized"}` and plans to show them in one pile at the end, then archive them as verbatim model quotes.

Both plans need adjusting. For layout, the interface should walk through the Messages API response in order and render every `text` block and every non-empty `thinking` block. Both types matter: on Claude Opus 5.6, short remarks between tool calls stay in `text` blocks, while summaries of reasoning and of progress updates (text longer than a sentence or two) appear in `thinking` blocks.

As for the archive, summaries are for display only, since they aren't the model's original wording. The developer can also prompt Claude Opus 5.6 for progress updates.